A food bank's long-running agent on Claude Fable 5 handles donor lists, van routes and warehouse counts. The developer's template forwards staff requests as bare commands, such as "summarize canned goods stock," and the results are accurate but often aimed at the wrong use.

The missing piece is the reason. Claude Fable 5 tends to perform better when the prompt states the intent behind a request, because the context lets it connect the task to relevant information instead of inferring the intent itself. This matters especially for long-running agents that draw on multiple workstreams. A suggested pattern:

```text
I'm working on [the larger task] for [who it's for]. They need [what the output enables]. With that in mind: [request].
```

Filled in, the request becomes: "I'm working on next week's delivery plan for the van coordinators. They need to know which sites will run short. With that in mind: summarize canned goods stock."